**Staging and production MCP endpoints: which value links server and toolset?**

*My Go app talks to Claude through the MCP connector, and the endpoint differs per environment. When the address changes, does the toolset need the new address as its reference?*

No, the link is the name. `anthropic.BetaRequestMCPServerURLDefinitionParam` describes a server with `URL` (such as `https://mcp.example.com/mcp`) and `Name` (such as `my-server`). The toolset's `MCPServerName` must repeat that `Name`. You can vary the URL and share one constant for the name:

```go
const serverName = "my-server"

servers := []anthropic.BetaRequestMCPServerURLDefinitionParam{
    {URL: mcpURL, Name: serverName},
}
tools := []anthropic.BetaToolUnionParam{
    {OfMCPToolset: &anthropic.BetaMCPToolsetParam{MCPServerName: serverName}},
}
```

Here `mcpURL` is your per-environment string. Pass `servers` as `MCPServers` and `tools` as `Tools` on `client.Beta.Messages.New`. The connector is a beta, enabled with `anthropic.AnthropicBetaMCPClient2025_11_20` in `Betas`.